# Worked example: tidying the mcp-tunnel namespace

Priya inherits a Helm install of a Claude Enterprise MCP tunnel and is asked to remove leftovers from the `mcp-tunnel` namespace. The install used the **Setup token** option, in which the stack's setup component creates a certificate authority (CA) and registers it with an Owner's token through the beta tunnel certificate API. Setup passed, and she finds three Secrets.

| Secret | Decision | Reason |
| --- | --- | --- |
| `tunnel-connect` | Keep | It stays in every install |
| `mcp-tunnel` | Keep | It contains the CA key that renews the server certificate |
| `tunnel-setup` | Delete | The running stack no longer needs the token |

```bash
kubectl -n mcp-tunnel delete secret tunnel-setup
```

Two follow-ups come with that deletion. The token remains usable after its Secret is gone, so Priya asks an Owner to revoke it under **Setup tokens** on the tunnel's page and then to compare the CA fingerprints of the tunnel's installs with **Certificates**. She also leaves `certificates.setupTokenSecret` untouched in `values.yaml`, although it now names a missing Secret: later upgrades and syncs work without that Secret.

The table would look different under the other certificate options. An install with **Your own CA** keeps `mcp-tunnel` for the same renewal reason. A `tunnel-ca` Secret (your own CA) or a `tunnel-tls` Secret (your own server certificate) must survive as long as `values.yaml` refers to it.

Finally, Priya notices that the directory holding `values.yaml` says nothing about which chart is deployed. She gets the verified chart version and digest from the previous engineer and records them there, because any later change to the install asks for both.